**Decision guide: customizing what you see in the Claude Code desktop app**

The Claude Code desktop app, as redesigned by Anthropic and released on April 14, 2026, has several controls for fitting the interface to the way a person works. The right control depends on the need.

**If the question is how much of Claude's activity to watch,** choose among three view modes, named Verbose, Normal and Summary. They span a range. One end gives full transparency into Claude's tool calls, and the other shows just the results.

**If the tools are not where you want them,** move them. Each pane can be dragged and dropped, so the chat, diff viewer, preview and terminal can sit in any grid you choose. Someone reading code changes might put the diff viewer beside the chat, while someone running builds might put the terminal there.

**If you would rather use the keyboard,** look up the new shortcuts. They cover session switching, session spawning and navigation. Pressing ⌘ + / (or Ctrl + /) displays the full list.

**If you want to know how much you have used,** check the new usage button. It reports two things at a glance: your context window and your session usage.

Alongside these controls, the redesigned app streams responses while Claude is generating them, and Anthropic says it rebuilt the app under the hood for reliability and speed.